**`read_only_repositories` never repeats a write access entry on read**

`read_only_repositories` is a Claude Tag Bundle's read-only list. In a Get Bundle Repositories response, it excludes any repository that has write access, because such a repository appears only in `repositories`. A person can still have granted both kinds of access in claude.ai. That second grant stays hidden until the repository is removed from the write access list, and then it surfaces as read-only. Sending both lists without the repository removes both grants. This applies to the Claude Tag API, in beta for Claude Enterprise organizations only.